Every request in a university department's #facilities-help channel goes through Tomás, who checks whether the broken heater was already reported, answers when he knows the answer, and otherwise pings whoever is responsible. He wants that routine to continue while he is busy elsewhere.

Claude Tag can take it on as a standing role, meaning an ongoing job that Claude keeps for a Slack channel. If Claude isn't in the channel yet, Tomás adds it with `/invite @Claude`. Then he pastes the first of the two triage setup messages:

```text
@Claude remember for this channel: when someone tags you on a request, check whether it duplicates something already reported, answer it directly if the answer exists, and otherwise route it to the right owner with a one-line summary. Track recurring themes.
```

The second setup message, sent after this one, schedules a weekly rollup of the channel's requests.